**Which desktop tools are safe to wave through without a prompt, if everything else should need a human?**

Four tools have no effect on the desktop in the beta computer toolset of the Claude Python and TypeScript SDKs: `screenshot`, `zoom`, `cursor_position`, and `wait`. Approve those in `confirm`, your approval callable, and ask about the rest. That design fails closed. The opposite design, a list of tools to ask about, silently approves anything left off the list, including a tool added later.

```python
from anthropic.tools.computer import BetaComputerConfirmContext

NO_EFFECT = {"screenshot", "zoom", "cursor_position", "wait"}


def confirm(context: BetaComputerConfirmContext) -> bool:
    if context.member in NO_EFFECT:
        return True
    return ask_user(f'Allow the "{context.member}" tool?')
```

In this Python version, `ask_user()` is your own prompt function and `context.member` is the tool's name.